# Reading a first web fetch request line by line

The Python script below is close to the smallest useful program for Claude's web fetch tool on the Messages API. Web fetch is a server tool, which means the API retrieves the page during the request.

```python
import anthropic

client = anthropic.Anthropic()

response = client.messages.create(
    model="claude-opus-5-6",
    max_tokens=4096,
    messages=[
        {
            "role": "user",
            "content": "Please analyze the content at https://example.com/article",
        }
    ],
    tools=[{"type": "web_fetch_20250910", "name": "web_fetch", "max_uses": 5}],
)
print(response)
```

**The `content` string.** The address goes in the user message, not in the tool definition. It also supplies the reason to fetch: `claude-opus-5-6` uses the tool when a request points at a specific page or document, and a URL in the conversation or in an earlier tool result does that. Swap in "What are best practices for REST API design?" and the model answers directly, since no page is referenced.

**`"type": "web_fetch_20250910"`.** This selects the basic version of the tool.

**`"max_uses": 5`.** This optional field caps fetches in a single turn. Deleting it leaves no cap, because the tool has no default limit. One exception applies to Resumable Messages, a beta feature: when a turn is resumed with a resumption token, the number is applied per request, so the turn's total can go past 5.

**What the script cannot show.** An organization admin can switch web fetch off on the Capabilities page of the Claude Console (https://platform.claude.com/settings/capabilities). In that state this request fails with a 400 `invalid_request_error` saying web fetch is not enabled. While the tool is on, the same page lets the admin set allowed or blocked domains.